**Would a key alias or short key ID satisfy the encryption condition on EFS transcript and review uploads?**

The condition is a `StringEquals` match against the full ARN of the bucket's KMS key, so the write has to name the key that way. In the Amazon S3 Terraform setup file for Claude Platform's Enterprise Frontier Safeguards (EFS), every `s3:PutObject` statement on the transcripts and review roles includes these two entries:

```hcl
"s3:x-amz-server-side-encryption"                = "aws:kms"
"s3:x-amz-server-side-encryption-aws-kms-key-id" = aws_kms_key.retention.arn
```

The first makes the request ask for SSE-KMS (server-side encryption with KMS), and the second pins it to this bucket's key. They cover transcripts, the transcripts setup probe, review cases, summaries and notices. The verify role is different: its probe writes under `verify/*` and `safeguards-data/verify/*` have neither condition.